**`StartRawRecording`**

`StartRawRecording()` is a method of `IMeetingRecordingController` in the Zoom Meeting SDK for Windows. The zoom-meeting-sdk-windows skill in the Zoom plugin says it is required and must run first, ahead of any raw video subscription. The controller comes from `meetingService->GetMeetingRecordingController()`. Before starting, the code confirms that `CanStartRawRecording()` returns `SDKERR_SUCCESS`. After starting, the skill's example sleeps for 500 milliseconds so that recording can initialize.

```cpp
IMeetingRecordingController* recordCtrl =
    meetingService->GetMeetingRecordingController();

SDKError canStart = recordCtrl->CanStartRawRecording();
if (canStart != SDKERR_SUCCESS) {
    std::cout << "Cannot start recording: " << canStart << std::endl;
    return false;
}

recordCtrl->StartRawRecording();
std::this_thread::sleep_for(std::chrono::milliseconds(500));
```